A marina's berth-booking system exposes an MCP (Model Context Protocol) server that lives only on the harbour office LAN. The developer's current trick is exporting a spreadsheet each morning so Claude has something to read, and she wants live answers instead.

MCP tunnels on Claude Platform connect Claude to MCP servers in a private network. She runs a tunnel stack inside that network, made of two containers. The first is cloudflared, Cloudflare's open-source tunnel connector, which dials out to the tunnel edge (Cloudflare's edge servers). The second is the proxy, Anthropic's routing component, which passes each request to the berth-booking server.

She has to ask before deploying, since the feature is in research preview; the request form is at https://claude.com/form/mcp-tunnels. If the marina used Claude Enterprise, she would follow the separate MCP tunnels documentation for that product.